**Per-environment federation rules on AWS**

A federation rule in Workload Identity Federation uses its `match` block to select which AWS workload tokens can be exchanged for Claude API access. Production, staging and development should each have a distinct rule instead of sharing one widened prefix. Within each rule, restrict `match` to the narrowest scope that fits, such as a full IAM role ARN or an exact EKS `system:serviceaccount:<namespace>:<name>` subject.